Hundreds of wedding-seating plans are drafted each week by an event planner's agent, and nobody looks back at how it got to them. The founder wants a second pass over the work that stays out of the live conversation.

One optional safeguard for Claude Managed Agents (beta) is an offline reviewer that reads every transcript. It is a review job that you run yourself, and it reads each session's events. The recommended scope is each session that went idle or terminated, reviewed on a schedule.

The founder's developer could run the job nightly over that day's idle and terminated sessions. Transcripts persist until they are deleted, so they remain for the job to read. Any cleanup of old sessions should come after the review, with events worth keeping stored in the company's own logs.